**If deployments already reference the new agent, why would they be archived?**

*My Anthropic Terraform change adds a new agent, updates every deployment's `agent` argument and deletes the old agent's block. Nothing references the old agent anymore, so the deployments should be safe, right?*

They aren't safe. By default Terraform destroys the old agent first, before the deployments move. Destroying or replacing an agent permanently archives all of its deployments, so repointing them in the same apply doesn't save them. The plan gives no warning, because it doesn't show this archiving.

Use two applies. In the first, add the new agent, repoint the deployments and turn off the old agent's deletion protection while its block stays in place. Once that succeeds, remove the old block and apply again.